The RailCore connector for Claude, which answers Indian Railways questions, includes these tools for trains, stations and schedules:

```
find_train
find_station
find_trains_between
stations_near
get_live_train_status
get_station_board
get_train_schedule
get_coach_position
food_at_halts
accessibility_help
rush_signal
```

That makes eleven tools in this group. They appear in RailCore's listing in the Claude marketplace on claude.com, alongside other tools for seats, fares, PNRs (booking reference numbers), trips and preferences.